### A dummy that always says the same thing

**Asker:** A colleague wants to run a fake "model" through our Claude eval that returns one fixed string for every case. Seems pointless, since we know it's wrong.

**Answer:** Knowing it's wrong is what makes it useful. This is a null baseline: known-bad input sent through the whole eval pipeline before the first full pass. A constant answer like your colleague's is one form; empty output and the majority class (always predicting the most common label) are the others. The null baseline is supposed to fail. If it doesn't, the grader is too lenient, which means it is accepting output that did none of the work, and its passes on real Claude responses deserve the same doubt.